**I'm new to this. I want a link that opens the Claude app on a specific branch. Can I just pass the branch name on its own?**

No, `branch` requires `repo`. A `https://claude.ai/code/new` link prefills the new Claude Code session page in the Claude mobile app, and two parameters handle the code location. `repo` selects a GitHub repository and is written in `owner/name` form. `branch` then selects a branch inside that repository, so the two have to appear together:

```text
https://claude.ai/code/new?repo=acme/web-gateway&branch=main
```

Using `repo` without `branch` is fine. Keep in mind that if the Claude app isn't installed on the device, the link opens in the browser, and the browser ignores `branch`.